The pre-round checks of `/claude-api hillclimb`, the ones that must pass before round 1, are a subset of a larger eval audit and not the whole list. They include proving that the eval can detect the desired win, proving that the mechanism behind the score is wired up, recomputing the headline number from raw per-case results, and spot-checking the grading on baseline failures. The full audit covers the cases, runner and grader of the Claude-powered app's eval. Any eval that `/claude-api build-eval` did not produce has not been through it yet.